Data privacy is always customers' first concern about AI, "the critical foundation we have to address before we can even begin discussing capabilities." That view comes from David Horn, who leads AI at the financial platform Brex, quoted in an Anthropic case study. He said Brex values Anthropic both for its powerful models and for how it positioned them for enterprise needs.